**I set our Claude Enterprise default to Sonnet 4.6, but a colleague's chats keep opening on Opus 4.7. I thought the default forced everyone onto one model?**

An organization default model is a starting point and doesn't lock anyone in. Members can select a different model for any conversation, and by default Claude remembers that last selection and uses it for their next conversation.

That matches what you're seeing: your colleague started on Claude Sonnet 4.6, switched a conversation to Claude Opus 4.7, and now keeps starting on Opus 4.7. The next time you change the organization default, the new default will replace their selection. If you want every new chat to open on Sonnet 4.6 whatever they used last, turn on "Always start with the default model and effort level."